**Q: Is there a draft mode for edits to a published Sign in with Claude app? I'd like to stage a new name.**

A new name on a live app saves at once and sends the app back to review. The same holds for a new logo, a new homepage, and a new redirect URI, unless the domain rules exempt that URI (adding one on `localhost` doesn't start a review, for example).

While Anthropic reviews the change, people can usually keep signing in, but they see your homepage's hostname where the app's name and logo would be. A new homepage hostname is stricter: it limits sign-in to test users until Anthropic approves it. This applies to OAuth apps in the Sign in with Claude beta.